Three questions sit on Gabriel's whiteboard at a travel startup: how will users find published instruction sets, when does an agent switch one on, and how can detail be revealed gradually? He assumes one Model Context Protocol (MCP) group answers all three alone.

The Skills Over MCP Working Group defines how agent skills, meaning rich, structured instructions for agent workflows, work through MCP, but it coordinates each of these topics with a neighboring group. For skills discovery, distribution, and registry schema changes, it works with the Registry WG (working group). For skill activation and how agents consume server metadata, it works with the Agents IG. For progressive disclosure patterns, it works with the Progressive Disclosure WG. Gabriel's first question maps to the Registry WG, his second to the Agents IG, and his third to the Progressive Disclosure WG.